**What soft-deprecating `includeContext` does for MCP clients**

The soft deprecation of `includeContext`, the context-inclusion param of `sampling/createMessage`, made context support explicitly optional for Model Context Protocol (MCP) clients. SEP-1577, the proposal created on 2025-09-30 that introduced the change, gave two effects: client implementations become less complex, and context-free sampling implementations are encouraged. The proposal reflects the design at acceptance, and the current MCP specification remains the authority on requirements.